# Quick reference: organizing classic projects and chats in Claude

**Where projects are listed**

| Tab on the Projects page | What it lists |
|---|---|
| "Your projects" | Projects you created yourself |
| "Organization" | Projects that other members shared with your organization |
| "Shared with you" | The third place to look |

When a project doesn't turn up, go through all three tabs.

**Keeping a project within reach**

Pinning puts a project in your projects and chats list, which is visible when you hover over the left side of your account. On the Projects page, click the three dots ("...") at the project's upper right corner and select "Pin." From inside an open project, click the pin icon in the upper right corner instead.

**Filing a chat under a project**

A standalone chat, meaning one that sits outside any project, can be moved in:

1. Click the three-dot menu "···" next to the chat name.
2. Choose "Add to project."
3. In the Move chat modal, browse or search for the project.
4. Click the project to move the chat.

That dropdown menu within the chat also handles the reverse and sideways cases: taking a chat out of a project, or shifting it from one project to another.

**Letting Claude Duet see projects**

Claude Duet is able to work with your projects, and the selection of which ones it sees is yours. It cannot message classic projects.